**Decision guide: send or omit an `Mcp-Param-{Name}` header?**

In the Streamable HTTP transport of the Model Context Protocol (MCP), protocol version 2026-07-28, a server may tag a tool parameter with `x-mcp-header` so that its value also appears in an `Mcp-Param-{Name}` HTTP header. The annotation is optional for servers, but Streamable HTTP clients MUST support it. Clients on other transports, such as stdio, MAY ignore it. Whether the header belongs on a given `tools/call` request depends on the arguments.

**Does the call give the parameter a value?** Send the header; the client MUST include it. With `"x-mcp-header": "Region"` on `region` and `"region": "us-west1"` in the arguments, the request carries `Mcp-Param-Region: us-west1`. The server MUST check that the header matches the body.

**Is the value `null`?** Leave the header off. The client MUST omit it, and the server MUST NOT expect it.

**Is the parameter missing from the arguments entirely?** The outcome is identical to the `null` case: no header from the client and no expectation from the server.

**Could the client skip the header and rely on the body alone?** No. Omitting the header while the value is present in the body makes the client non-conforming, and the server MUST reject the request.

**What if the server answers with `HeaderMismatch`?** That is JSON-RPC error `-32020`. When it was raised because required `Mcp-Param-*` headers were absent or differed from the body, the tool's `inputSchema` may have changed. The client SHOULD request `tools/list` to look for such changes, then resend the original request with the headers that are now appropriate.